# Getting an MCP proposal submitted for review

At any time of year, a Model Context Protocol (MCP) proposal can be put forward for review, but a working group lead or a Core Maintainer is the one who submits it. Authors should not treat a submission as a promise, since it secures neither time for review nor a place in a specification release. The destination for these proposals, known as SEPs, is the SEP review queue at https://voting.modelcontextprotocol.io/p/seps.